`tool_result` is the content block type that carries the outcome of a text editor tool (`str_replace_based_edit_tool`) call back to Claude in the Claude API's Messages API. For a failed call, the block sits in the `content` of a message with `"role": "user"` and holds the call's `tool_use_id`, the error text in its own `content` field, and `"is_error": true`. All failures share this shape.

```json
{
  "role": "user",
  "content": [
    {
      "type": "tool_result",
      "tool_use_id": "toolu_01A09q90qw90lq917835lq9",
      "content": "Error: Permission denied. Cannot write to file.",
      "is_error": true
    }
  ]
}
```